An API key that worked while trying Claude Platform on AWS in the Claude Desktop on 3P app can't be saved in the Enterprise Admin Console, which stores no API keys. A console-managed deployment authenticates another way: people sign in as themselves with AWS sign-in, devices use an AWS profile, or a local script supplies the key. Under **Organization settings > Desktop 3P > Connection** on claude.ai, those methods are the **Credential kind** values **Interactive sign-in**, **Cloud vendor profile** and **Helper script**, in that order.